Every week, an operations assistant at a brokerage copies pieces of lease summaries into different places: the parties go to one spreadsheet tab and the rent terms to another. She asks a colleague who codes whether the copying can be automated.

It can, if the request to the Claude API asks for a structured summary. In the Claude Cookbook's guided sublease example, the prompt has Claude put each part of the summary in its own XML tag. The run with `claude-sonnet-5-5` returned blocks like this one:

```text
<term and rent>
- Start Date: April 1, 2006
- End Date: 5 years from commencement
- Monthly Rent: Escalating schedule starting at $5,750 in year 1 up to $6,223.33 in year 5
- Security Deposit: Not specified
</term and rent>
```

Because each block is tagged, code can parse it out individually. XML is not required: the Cookbook notes that JSON or any other format could do the same job.